**Q: While creating an Enterprise Admin API key I came across a scope named `read:academy`. What does it unlock?**

It gives the key access to an Admin API endpoint that Anthropic added on December 21, 2026 for Claude Enterprise organizations. The endpoint reports on Claude Academy courses (academy.claude.com): which members of the organization took which courses, and who completed them.

The endpoint takes an Enterprise Admin API key that has the `read:academy` scope, so include the scope if the key will feed something like a course completion report. One exception applies: the endpoint isn't available to organizations with HIPAA readiness enabled.